**Surely late system instructions are an Opus-only perk? We mostly run Haiku and Sonnet.**

They aren't limited to Opus. Mid-conversation system messages, which are `role: "system"` entries appended to `messages` in the Claude Messages API, are supported in five families:

- Opus: `claude-opus-4-8`, `claude-opus-5`, `claude-opus-5-5`, `claude-opus-5-6`
- Sonnet: `claude-sonnet-5-5`, `claude-sonnet-5-6`
- Haiku: `claude-haiku-5-5`
- Fable: `claude-fable-5`, `claude-fable-5-1`, `claude-fable-5-2`
- Mythos: `claude-mythos-5`, `claude-mythos-5-1`, `claude-mythos-5-2`

The beta for mid-conversation tool changes, which adds or withdraws tools between turns, covers exactly these models as well. Compare your model IDs with the list. If one of your Haiku or Sonnet versions isn't there, either migrate to a supported model or put the instructions in the top-level `system` field.